`allowedMcpConfigFlagServers`, the managed Claude Code setting (v2.1.359 or later) that names MCP servers an app such as Xcode may pass with `--mcp-config` while `disableSideloadFlags` is on, comes with two limits. First, when the app passes a listed server, Claude Code skips any plugins passed with the `--plugin-dir` flag. Second, if the organization deploys a `managed-mcp.json` file, Claude Code still rejects the app's `--mcp-config` servers.